Anthropic support for Claude and Claude Console accounts works best with one conversation per issue. When no answer has arrived yet, the user should not open another request about the same problem. A second request creates a duplicate that has to be triaged again, which usually slows the answer down. The right step is to send a reply in the conversation that already exists.